How accurately Claude reflects a law firm's standards depends on how complete the uploaded reference materials are. The floor is the firm's review playbook or guidelines, a standard template that shows which language the firm prefers, and whatever lists of prohibited or flagged terms exist. With those core documents in hand, Claude can produce a contract review standards guide, the reference that is then uploaded to a Claude Project's knowledge.